Charts, tables, diagrams and icons can all be generated for a PowerPoint presentation from within Claude, and a deck that already exists can have its slide content and layouts reworked there too. The tool that handles both jobs is Plus AI MCP, a plugin listed on the Claude marketplace for creating and editing presentations with Plus AI.